Claude's `document` content blocks accept more than PDFs. Plain text files, for example .txt, .csv, or .md, can be used directly: upload the file to the Files API with the MIME type `text/plain`, then reference it by its `file_id`. Binary formats such as .xlsx or .docx are unsupported in document blocks, so those files have to be converted to text or PDF before being sent.